**Three quick ones on memory stores in self-hosted sandboxes:** which beta header, ZDR or not, and do transcripts go away when a session finishes?

**Answer:** For memory stores in Claude Managed Agents self-hosted sandboxes:

- **Status and header.** The feature is in beta on the Claude API, and its beta header is `managed-agents-2026-04-01`.
- **Zero data retention (ZDR).** It is not eligible for ZDR. The exception is self-hosted Managed Agents under Legacy ZDR.
- **Transcripts.** They don't disappear when the work is over. Sessions are stateful resources, and their transcripts persist until you delete them, so removing one is an action that you take yourself.